Late on a Thursday, Rafael, an endpoint administrator, pushed an edited list of the company's internal address ranges to developer laptops. By Friday, developers trying to sign in to Claude Code on those machines see a `/login` message that starts with `gatewayInternalNetworks in managed settings`.

`gatewayInternalNetworks` is the managed setting that declares which network block holds the organization's Claude apps gateway, its own sign-in service for Claude. A message with that opening means the value breaks one of the setting's validation rules, and the message names which one. Until the value is fixed, Claude Code refuses new gateway sign-ins on the machine.

Rafael asks a developer for the full message text, then corrects the entry it names in the managed settings source that he deploys. After that, the developers rerun `/login`.